**Human control in Stage 6 (Maintain)**

Stage 6 (Maintain) of the AI-native SDLC playbook lets a trigger start Claude autonomously, yet it keeps people in control at three points. A service owner triages and approves the agent's findings. Any change that results goes through the normal pull request review gate. The runbooks the agent may trigger, such as the rollback-deploy runbook in the playbook's example, are limited to those approved in advance.